To keep existing scripts running, Anthropic left API keys able to perform sensitive Admin API actions in some Claude Console organizations by turning on an exception for them. Your organization may be one of these, even though the default is that no type of key can change access, weaken protections, or move data. The way to find out is to visit the Security page at https://platform.claude.com/settings/security and read the state of **Allow API keys to perform sensitive actions**. If no script, tool, or job still depends on it, turn it off.